**Choosing between failing and continuing when history has changed**

Some applications want a Claude Opus 5.5 request to fail whenever a resent thinking block no longer matches its conversation, and others want a way to continue after that 400. One beta field serves both needs: `"error"` gives the failure, and `"drop_block"` is the resend option.

```
anthropic-beta: thinking-binding-controls-2026-08-01

thinking: {type: "adaptive", block_binding: {prefix_mismatch_behavior: "drop_block"}}
```

The header line is required, since without it the Claude API answers with a 400 ending `block_binding: Extra inputs are not permitted`. The field's full path is `thinking.block_binding.prefix_mismatch_behavior`.